Keeping the last few exchanges intact in a restarted Claude message thread is optional. If you want them, they follow the `assistant` message that holds the summary, the list ends with a `user` message, and on models with preserved thinking they lose their `thinking` and `redacted_thinking` blocks. If you skip them, they are still covered, including `tool_result` blocks sent in the request that hit the trigger. Whole-conversation coverage is a property of the `compaction` block from beta threshold compaction on the Claude API, Claude Platform on AWS, and Claude in Microsoft Foundry.